**Primary model pin and billing on Agent Platform**

A model pin sets which Claude model Claude Code uses on Google Cloud's Agent Platform (Google managed), and it affects cost. If you don't pin a primary model, you're billed at the Claude Opus rate: with no model pinned, the primary model is `claude-opus-5-5`. Claude Opus models have a higher per-token price than Claude Sonnet models. The Google Vertex AI login wizard lets you pin models, and `/setup-vertex` reopens it later.